**Claude Code session transcript: contents beyond the chat**

A session transcript is the plaintext record of a conversation that Claude Code saves under `~/.claude`. It is not limited to your messages. The transcript can also include the material Claude Code sends to the model together with them: the system prompt, the tool definitions, the request parameters, and any instruction files that were loaded, for example CLAUDE.md, the file of instructions loaded into context at session start.